**Should I filter `compliance_api_accessed` out of my pipeline?**

*My Claude Activity Feed export contains `compliance_api_accessed` events that seem to be my own poller. Safe to drop them as noise?*

Keep them. Most calls to the Compliance API emit a `compliance_api_accessed` activity, and ingesting these into your SIEM (security information and event management system) next to the other activity types gives you a record of who queried compliance data and when.

Read that record in one direction only. An entry shows that access happened, but a missing entry shows nothing, because some Compliance API calls leave no activity in the feed even when they succeed. A quiet stretch is therefore no evidence that compliance data went unqueried.